**Claude Code finished my task and told me what it did in three lines. It wrote the code, so it knows best whether it's right. Can I just commit?**

Not on the summary alone. Claude Code often reports back briefly, and beneath that short description there can be many changed files, some with small edits and some with major ones. The session that wrote the changes and explained them is often not the best judge of their quality.

Two checks are good practice before you keep the work. First, look at every change yourself; the `/diff` command shows them. Second, have Claude review the change again from a clean context, meaning one that carries none of the current session's history. The `/code-review` command gives you that second review.